**Q: I've been told that Datadog query parameters with square brackets in their names need special handling in curl. Is that really the case?**

That is correct. Many Datadog REST API query parameters are bracketed, for example `page[size]` and `filter[query]`, and they need either `curl -g` or percent-encoding. The `datadog-api` skill, in the datadog plugin of Anthropic's claude-tag-plugins repository, has a helper called `ddog` whose `-g` handles the brackets. With plain curl, you add the flag yourself:

```bash
curl -g "${DD_API}/api/v2/logs/events?filter[query]=status:error&page[limit]=50" \
  -H "DD-API-KEY: ${DD_API_KEY}" \
  -H "DD-APPLICATION-KEY: ${DD_APP_KEY}"
```

Here `${DD_API}` is the API base URL, such as `https://api.datadoghq.com`. The skill's `SKILL.md` describes the requirement under "Request setup".